Before forwarding a machine-written company report to colleagues, a research editor wants to confirm that readers are told how it was made, wherever they start reading.

Reports from the earnings-preview-single skill, in the S&P Global plugin in Anthropic's anthropics/financial-services repository, must carry the text "Analysis is AI-generated — please confirm all outputs" in exactly three places. The skill says the report is incomplete without it. The first is a centered yellow banner immediately before the cover header. The second is a prominent yellow banner inside the page-footer div. The third is the first line of the appendix, before its table. The header and appendix use this markup:

```html
<div class="ai-disclaimer">Analysis is AI-generated — please confirm all outputs</div>
```

The footer uses a different class:

```html
<div class="footer-disclaimer">Analysis is AI-generated — please confirm all outputs</div>
```

The editor can check all three spots.